The `opus` and `sonnet` model aliases changed in Claude Code v2.1.354: `opus` began resolving to Opus 5.6 and `sonnet` to Sonnet 5.6. In Claude apps gateway sessions, the aliases resolved to these models only after the gateway offered them. Earlier versions had used Sonnet 4.5 on the Amazon Bedrock Invoke API, Sonnet 4.6 on Claude Platform on AWS, and Sonnet 5.5 on Claude Models on Google Cloud (Anthropic managed). As of v2.1.354, EU and Asia Pacific regions on the Amazon Bedrock Invoke API could keep Opus 5.5 and Sonnet 4.5.